**Porting notes for a Go client**

These notes cover moving a Go program from Claude Managed Agents on the Claude API to the beta on Amazon Bedrock. In the Go SDK, agents are at `client.Beta.Bedrock.Agents` and sessions at `client.Beta.Bedrock.Sessions`.

| Go field | REST and Python name | Use on Amazon Bedrock |
| --- | --- | --- |
| `EnvironmentID` | `environment_id` | ARN of the session's sandbox |
| `DefaultConfig.PermissionPolicy` | `default_config.permission_policy` | The policy that a toolset received |
| `Usage` | `usage` | What the application tracks in place of a session budget |

**Local runs.** To execute tools on your own machine, give `EnvironmentID` the self-hosted environment ARN of your Amazon Bedrock project.

**Policy check.** Permission policy defaults are not the ones you know from the Claude API, and a call can run without approval. After creating or updating an agent, read `DefaultConfig.PermissionPolicy` for each toolset in the response. Agents made in the Amazon Bedrock console need the same inspection, because the console applies values of its own.

**New code path.** On the Claude API, calls from the agent toolset don't wait by default, so the existing program might have no branch for a call that needs confirmation. Add one. When several calls are pending, loop over them and send a separate request per confirmation.

**Removed features.** Three settings have no direct counterpart. Replace session budgets with your own tracking of `Usage`. Replace scheduled deployments with Amazon EventBridge Scheduler. Replace the inference geo setting with the prefix of the ID in `Model`, such as `eu.` or `global.`.